Priya maintains a payments service and keeps a long refactor running in a background Claude Code session. To tidy up, she ran `git worktree remove` on that session's folder, and git refused because the worktree was locked. She suspected something was broken.

The refusal is intended. A git worktree is a separate working directory with its own branch, and Claude Code places a `git worktree lock` on the one it created for a backgrounded session for as long as that session runs. The lock makes the periodic sweep, Claude Code's automatic cleanup of old worktrees, keep the folder, and it makes `git worktree remove` refuse it.

Worktrees that Claude Code creates for agents get the same kind of lock. It stops concurrent cleanup from deleting the directory during the agent's first run, before any resume. Priya's folder is protected because her refactor is still working in it.